**Q: We're pinned to a 0.x release of the Anthropic PHP SDK. Going to 1.0.0 is just a version-number milestone, right? Safe to bump without checking anything?**

No, 1.0.0 was marked as a breaking change. Version 1.0.0 of the Anthropic PHP SDK (`anthropics/anthropic-sdk-php`), released on 2026-10-21, added support for the new API version `2026-10-21`, and that support is the item flagged as breaking. Test your integration before moving from a 0.x release to 1.0.0.

That release also extended the call that lists spend limits in two ways: it added a `workspace_id` filter and the `usage_tier` scope type. Code that needs either one requires 1.0.0 or later.